**`RefreshOnHoldError` and `RefreshOnHoldException`**

Both names refer to one failure in Anthropic's Linked billing refresh sample (Claude Platform OAuth, beta); C#, Java and PHP use `RefreshOnHoldException`. In Python, `refresh_connection()` raises it when a refresh token must not be sent again, and on every later call for that customer.

```python
class RefreshOnHoldError(Exception):
    new_tokens: ConnectionTokens | None = None
```

The stored record keeps `on_hold` and `hold_reason` to explain the hold. If only the secret store write failed, `new_tokens` (`newTokens` in TypeScript, Java and PHP; `NewTokens` in C# and Go) holds the tokens to store.